**Q: I'm about to point a Data Studio report at our warehouse in BigQuery, and I'd like to know what the queries will cost first. Am I right that the Data Studio Skills - Automations.app plugin checks that ahead of time?**

You are right. The skill for this in the Data Studio Skills - Automations.app plugin, listed in the Claude marketplace, is `data-studio-bigquery-source`. Its listing says it plans a scoped BigQuery source for Data Studio in one of three forms: a table, a view, or a custom query. Before that source is put to use, the skill estimates the query cost and also audits IAM, the access permissions involved.